During a Claude rollout, many employees fall into typing brief prompts without any connector linked to their work tools. Trainers counter the habit by showing delegated work right next to ordinary chat, which is a required part of enablement. Admins counter it by urging people to authenticate connectors when provisioning happens. Claude Academy's playbook for scaling workflows across an organization calls this default behavior the "chat trap."